A Claude Enterprise organization can check a GitHub-hosted plugin marketplace without sending any beta header, provided the request carries `anthropic-version` (for example, `anthropic-version: 2026-10-21`). Sending `anthropic-beta: ce-plugins-2026-09-01` is allowed too, though optional; once it is left off, the version header becomes mandatory. This header rule governs the Plugins API endpoint named Validate Plugin Marketplace Repository, at `POST /v1/organizations/plugin_marketplaces/validate_repository`.